Claude Managed Agents applies prompt caching itself, so Anthropic measured the benefit by pricing the same requests two ways instead of toggling a setting. On a Claude Haiku 5.5 run of its internal 79-task set, charging every input token at the input price gave 1.7 times the cached token cost, with each session priced by itself. The factor rises to 1.9 on the token counts as recorded, because each task's five attempts ran side by side and read each other's cache entries.